A business school lecturer is preparing a seminar on why companies exist, and he wants a working executive's view of how AI agents relate to that question. Yusuke Kaji, General Manager of AI for Business at Rakuten, drew the comparison in a Q&A with Anthropic about Claude Managed Agents, the agent-building APIs that Rakuten adopted. "The modern corporation was invented to reduce the cost of coordination," Kaji said. "We believe AI agents will do the same for innovation."

The lecturer can present the first sentence as Kaji's argument about history and the second as Rakuten's belief about what agents will do. Elsewhere in the conversation Kaji gave a practical case of lower cost: since an agent can work for hours toward a shared objective, Rakuten can "validate more hypotheses without investing as much cost and time."